**Letting Claude hear from a notifier plugin**

Priya maintains a mobile app. Her team's notifier plugin emits messages throughout the day, and she has been copying them into her Claude Code terminal by hand. She would like Claude to listen for them directly while she works.

The Claude Code CLI flag `--channels` fits this need. It names the MCP servers whose channel notifications Claude should listen for in that session. The value is a space-separated list of entries in the form `plugin:<name>@<marketplace>`, so Priya can name one server or several:

```bash
claude --channels plugin:my-notifier@my-marketplace
```

Two conditions apply. The flag is a research preview, and it requires Anthropic authentication, either through claude.ai or with a Console API key. Priya signs in through claude.ai, so she meets that requirement and starts her session with the plugin's name and marketplace filled in.